**New caching rules to learn for message threads?**

*I know prompt caching on the plain Messages API well. Does adding the `thread` parameter switch on some managed cache, or change who places the markers?*

Neither. A message thread (beta, header `message-threads-2026-08-12`) keeps the conversation on the server so later requests send only new messages, but it caches nothing for you. Prompt caching works as it does without a thread, and you still choose where the `cache_control` breakpoints go.

To cache each new turn, put a breakpoint on every request of the thread, for example a top-level `cache_control` sent with the same value each time. A request with no breakpoint might still read part of the conversation from the cache, so seeing cache reads doesn't show that new turns are being written.